Daniel, a data engineer, signed in to Google Cloud from his terminal, yet Claude Code still seems to act as an old service account from a previous pipeline.

He is using Claude Models on Google Cloud (Anthropic managed), the Anthropic-run Claude API reached through a Google Cloud project, with Claude Code v2.1.307 or later. Signing in with a Google account means creating Application Default Credentials using the gcloud CLI:

```bash
gcloud auth application-default login
```

The account he picks must hold the `roles/claude.user` IAM role on the project.

His leftover problem is `GOOGLE_APPLICATION_CREDENTIALS`. As long as that variable is set, Claude Code reads the file it points to and disregards whatever the login command saved. Daniel has to unset it so that his own Google account's credentials are used.